Vaults require the `managed-agents-2026-04-01` beta header, whichever model the agent runs on, because they are in beta on every model. A vault in Claude Managed Agents registers an end user's third-party credentials once so that sessions can reference them by ID. Beta headers in general give access to experimental features and new model capabilities before those become part of the standard API.